**Help desk ticket: "Please unpause Priya's reports"**

*System: self-hosted Claude Managed Agents (access by request through the Anthropic account team).*

**Request.** Priya left last month. One of her scheduled deployments, the agents that run at set times, is now paused, and we need it back. Two others still seem to be running.

**Reply from the administrator.** I can't unpause it. My role lets me read, pause, or archive anyone's deployment, but only its creator can update it, unpause it, or run it manually.

The pause came from the server. The vault that the schedule uses was archived, and when something a schedule depends on is archived or missing, the server refuses the run and pauses the schedule.

You can create a replacement. If you do that with your own sign-in and its runs need Priya's subagent, skill, or memory store, the server will save it and then refuse every run.

The other two are running because leaving, or losing a role, doesn't end a person's deployments; sessions keep starting in her name. To stop them permanently I will:

1. Look up her subject in the identity provider. That is her `sub` claim, unless `subject_claim` was set to a different claim.
2. List deployments with the subject, percent-encoded, in the `created_by_ids[]` query parameter. The request needs both the `managed-agents-2026-04-01` and `self-hosted-2026-12-01` betas; otherwise the server returns everyone's deployments.
3. Confirm that every result names Priya as creator.
4. Archive each one she created.